**Q: How does the ip-legal cease-desist skill treat privilege when a patent agent triages a patent matter?**

If the user is a registered patent agent and the matter is a patent matter before the USPTO (the US Patent and Trademark Office), the skill in Anthropic's claude-for-legal repository marks the triage memo privileged under the federal patent agent-client privilege. It cites *In re Queen's University at Kingston*, 820 F.3d 1287 (Fed. Cir. 2016), and ties the privilege to matters reasonably necessary and incident to the prosecution of patents before the USPTO. The skill calls the privilege narrow, because it does not extend to matters outside USPTO practice, and it says to bring matter-specific privilege decisions to supervising counsel.